Balance sheet, general ledger, profit and loss, revenue by client and trial balance are the five report types that Claude has a dedicated FreshBooks tool for. The matching tool names are `accounting-reports__get_balance_sheet_report`, `accounting-reports__get_general_ledger_report`, `accounting-reports__get_profit_and_loss_report`, `accounting-reports__get_revenue_by_client_report` and `accounting-reports__get_trial_balance_report`. Together these make up the `accounting-reports` group of the FreshBooks connector in the Claude marketplace.